Chatting with an AI has a limit: the person steers each step, and the time savings stop when that person leaves. Delegating an entire workflow goes further, provided the scientist can judge whether the outcome is trustworthy. Lessons on both topics, which produce a weekly field-reporting agent and a tested skill that carries out part of the scientist's work in their own manner, appear as "Learn to work agentically" in the AI Fluency for Scientists beta course on Claude Academy.